A backend engineer is making a log viewer for his team with Claude. He likes the colors of code editors and wants the tool to have that kind of character, but he lacks a designer's vocabulary for the prompt.

The `<use_interesting_themes>` block of `FRONTEND_AESTHETICS_GUIDE.md`, a prompt guide in Anthropic's archived repository `anthropics/riv2025-long-horizon-coding-agent-demo`, supplies it. The block opens by telling Claude to "Draw from established design languages and combine them in unexpected ways to create distinctive interfaces." It then lists reference themes for inspiration, and the first group is the one he has in mind:

```
- IDE/Terminal themes: Monokai, Dracula, Tokyo Night, Nord, Everforest
```

These five themes are offered as inspiration, and the block's opening instruction asks for unexpected combinations of established looks. The engineer could include the block in his prompt and name Nord or Dracula as his starting point.